An oncology fellow drafting her first drug trial knows some patients won't tolerate the full dose, but she is unsure how far to step it down or whether it can go back up. Anthropic's clinical-trial-protocol skill, a Claude Code skill in the anthropics/healthcare repository, covers this in its intervention step (Step 3, `references/03-protocol-intervention.md`). When a drug requires dose modifications, the dose reduction guidelines for protocol Section 6.2 tell Claude to reduce by one dose level for specified toxicities and to state a maximum number of reductions, typically 2-3 levels. A dose level is a preset step; the skill's example table runs 200 mg, 150 mg, 100 mg, then discontinue. Once reduced, the dose is not re-escalated. If toxicity recurs at the lowest dose level, the drug is permanently discontinued. The skill's protocols are preliminary and do not constitute FDA or IRB approval.